**I assumed I could tweak any request setting between turns of a message thread, but I got `thread_fingerprint_mismatch`. Why?**

Not every setting is free to change. In the beta message threads feature of the Messages API (header `message-threads-2026-08-12`), some request fields are fixed for a thread, and the API keeps a fingerprint of them to check later requests. When one of those fixed fields differs from the stored value, you get a 400 whose `error_code` is `thread_fingerprint_mismatch`.

The error message names the fields that differ, so start there. If the change was accidental, restore the original values and resend; the rejected request left the thread untouched and used no tokens. If you do want the new value, begin a new thread by sending the full conversation with `"thread": {"type": "create"}`.